**Q: I typed `/model sonnet` in Claude Code for one quick job, and now new sessions start on Sonnet too. How do I switch just temporarily?**

Typing `/model <name>` switches the model and also saves it as your default for new sessions, by writing the `model` field in your user settings. Pressing `Enter` on a row in the picker does the same.

For a session-only change, run `/model` with no argument, move to the model's row, and press `s`. Your saved default stays untouched. If you'd prefer another key, rebind `modelPicker:thisSessionOnly`. To repair your current default, choose the model you normally want with `Enter` or `/model <name>`.